A developer at a school-bus routing company maintains the shell profile that every engineer loads. It points their command-line coding assistant at a company relay so that traffic passes through one place, and he has assumed that the company's encryption key reaches everything the tool emits.

There is an exception. On Claude Enterprise, customer-managed encryption keys (CMEK) encrypt data with the organization's own key. When Claude Code connects through an LLM gateway or proxy, meaning a custom `ANTHROPIC_BASE_URL`, CMEK does not apply to Claude Code's operational telemetry.

To turn that telemetry off, he sets the `DISABLE_TELEMETRY` environment variable to `1` in the same profile that sets the custom base URL:

```bash
export DISABLE_TELEMETRY=1
```

Engineers who load the profile then run Claude Code through the relay with this telemetry disabled.